To save money, Lucas wrote a small router for his tutoring app that sends easy turns of a conversation to one Claude model and hard turns to another. Since deploying it, long sessions keep paying to store the same lesson material again.

The router works against prompt caching, the Claude API feature that temporarily stores an already-processed prefix server-side so later calls can reuse it at a fraction of the input rate. Caches are per-model. When a turn is routed to a different model string mid-conversation, the cache resets.

Keeping the same `model` value for every request in a conversation avoids this reset. If Lucas still wants to switch, he should count the lost cache reads in his cost comparison, using `usage.cache_read_input_tokens` and `usage.cache_creation_input_tokens` from each response.